**Screen reader support in the Claude Code VS Code chat panel**

The chat panel of the Claude Code VS Code extension works with screen readers without any setup, on extension version 2.1.236 or later. This applies to the chat panel only. The terminal interface is handled differently: the Claude Code command-line interface (CLI) has a separate screen reader mode, and you have to turn that mode on.